**Q: We're debating whether to build source citation in-house. Has a big company tried that and then commented on Anthropic's version?**

Thomson Reuters has. Jake Heller, Head of Product for its Claude-powered AI platform CoCounsel, said in Anthropic's June 23, 2025 announcement: "We first built this ourselves, but it was really hard to build and maintain." That experience, he said, was why the company was excited to test Citations, the API feature that lets Claude reference passages in source documents. In Heller's account, Citations makes citing and linking to primary sources much easier to build, maintain and deploy to users. He added that the capability helps minimize hallucination risk and strengthens trust in AI-generated content.